**Claude picks the memory file's name and layout**

In Claude Managed Agents, Claude can choose the filename and structure on its own when it saves to an attached memory store, a public beta container for text files that lasts across sessions. The Claude Cookbook example published April 24, 2026, with `claude-sonnet-4-6` as its default model, produced a Markdown file, typically something like `/preferences.md`. It was organized by topic under the headings Sizes, Style, Budget, Materials, Favorite Brands and Other Notes.